The `"default"` server-side refusal fallback, a beta in which a recommended model re-serves a declined request when the decline's category has one, can be used with seven models:

- Fable: `claude-fable-5-2`, `claude-fable-5-1`
- Opus: `claude-opus-5-6`, `claude-opus-5-5`, `claude-opus-5`
- Sonnet: `claude-sonnet-5-6`, `claude-sonnet-5-5`

The Anthropic C# SDK enables it on the beta messages call:

```csharp
Model = "claude-fable-5-2",
Fallbacks = new Default(),
Betas = ["server-side-fallback-2026-07-01"],
```

It is documented for two platforms only, the Claude API and Claude Models on Google Cloud (Anthropic managed).